A real-estate listing writer requests `claude-opus-5-6` and names a substitute model in case that one declines. After the substitute answers, the developer expects the next request to fail with a 404 and starts writing a handler, yet the failure never shows up.

The tool combines message threads (beta, header `message-threads-2026-08-12`) with server-side fallback, which is available with threads on the Claude API. A thread keeps one model, so the API doesn't store a turn that a fallback model wrote, and that response's `id` can't be continued.

The SDK thread helper spots the case itself. When a response has a `fallback_message` entry in `usage.iterations`, the helper keeps the response and, on the next turn, sends the full conversation in a new create request without waiting for a 404 error. That request keeps the `model` and `fallbacks` values that the developer set.